**Is there a way for my MCP App's UI to find out at runtime which device features Claude gave it?**

Yes. In the script of the view, which is one rendered instance of your app's UI in Claude, wait until `app.connect()` resolves and then read the sandbox permissions:

```js
await app.connect();
const granted = app.getHostCapabilities()?.sandbox?.permissions;
```

Each key is a feature that Claude granted to that view. Claude on mobile doesn't report these features, so this check won't give you the answer there.

The check is useful because a request in `_meta.ui.permissions` isn't always granted. A view loses the camera, microphone, location and clipboard write when Claude allows an origin for it to embed a website.